"These tokens expire within seconds, so why keep any state?" asks a developer at a commercial laundry pickup service, whose token endpoint remembers nothing between requests from customers' Claude agents.

A short lifetime does not replace the replay check on workload authorization grants, the JWTs that identify an agent in Claude Managed Agents and its organization (beta, available by request). Each grant has a `jti` claim, a unique ID set by Anthropic, for example `K7QZ3M2XVBN4WJ5RT6YHCD2PLE`. Before issuing an access token, the authorization server checks that it has not already accepted a grant with that `jti`. If it has, no token is issued, and the server returns a standard OAuth error such as `invalid_grant`.

The endpoint therefore needs a record of accepted `jti` values. Renewals do not resend old grants, since Anthropic signs a new grant to renew a token.